More refused actions, and less access for more apps, are what a Mac user should expect from computer use in Claude Code 2.1.335, which moved the feature to newer safety rules. A macOS user enabling it through `/mcp` sees a dialog with warnings that asks before it is switched on. Anyone who has computer use on already does not get that dialog.